Why transcribe a Zoom recording again after exporting it? One motive is running retention or search through a pipeline of one's own. Another is that Zoom-managed default transcript settings are not the ones required. A third is the wish to add summaries or tags through a custom flow. These are the three typical reasons listed by the `scribe` skill in the partner-built Zoom plugin for Claude for exporting recordings and re-transcribing them.